# Reviewing two access requests for Claude analytics data

An administrator receives two tickets about the Usage and Cost Analytics API (beta). Each needs a different kind of access.

**Ticket A: "We run on Claude Models on Google Cloud (Anthropic managed) and need cost figures."** An Admin API key is the wrong grant. Calls go through the organization-level base URL with Google Cloud credentials. The `/cost` endpoint needs the `costAnalytics.list` IAM permission. If the team later wants token counts, `/usage` needs `usageAnalytics.list`.

**Ticket B: "Group finance needs October 2026 cost for each linked organization."** This calls for a `read:analytics` key created at the parent organization level. It works with both `GET /v1/organizations/analytics/usage` and `GET /v1/organizations/analytics/cost`, across the child organizations linked under the parent. Rows are summed over the children unless the request says otherwise. Two parameters that only a parent's key can use change that: `group_by[]=organization_id` produces separate rows per child, and `organization_ids[]` keeps only the listed children. A listed ID that isn't a child of this parent matches nothing.

The administrator attaches a Python SDK sample that converts cents to dollars:

```python
from decimal import Decimal

import anthropic

client = anthropic.Anthropic()

rows = client.beta.organization.analytics.cost.list(
    starting_at="2026-10-01T00:00:00Z",
    ending_at="2026-11-01T00:00:00Z",
    group_by=["organization_id"],
    limit=100,
)

for row in rows:
    dollars = Decimal(row.cost.amount) / 100
    print(f"{row.group.organization_id}: ${dollars:.2f}")
```

The reply to Ticket B also carries a caution: child organizations with HIPAA readiness enabled are excluded from these reports, and the response gives no sign of it.